**Q: I started Claude Code with `--plugin-dir ./my-plugin`, but `claude plugin list` in my shell doesn't show the plugin. Did it fail to load?**

The missing entry doesn't indicate a failure. A plugin loaded by `--plugin-dir` or `--plugin-url` is a session-only plugin, and `claude plugin list` shows it only when the same flag precedes the subcommand:

```bash
claude --plugin-dir ./my-plugin plugin list
```

With the flag in that position, the plugin appears as `<name>@inline` under a heading that begins `Session-only plugins`. If a script reads the list with `--json`, the plugin's `scope` is reported as `session`.